So that Claude would always know which pages were open, the builder of a scholarship-search assistant appended a hand-formatted tab list to every string his browser code returned. The assistant uses `claude-sonnet-5-6`.

The SDK browser toolset, in beta for Python and TypeScript, makes the appended list redundant. Every successful result finishes with a `browser_state` block, which the SDK builds from the state report that the driver supplies through `_browser_state` (TypeScript: `browserState`). That report covers each open tab and what changed since the previous one.

For the four tab members, `new_tab`, `switch_tab`, `list_tabs` and `close_tab`, the `browser_state` block is the only thing Claude reads.

Errors are the exception. An error result has no `browser_state` block, so code that inspects results shouldn't assume one is present after a failed call.